**Got `model_does_not_support_mid_conversation_system`. What did I do wrong?**

*I changed which model my agent uses, and now the system event I send during a Claude Managed Agents session fails with this error. The payload is the same as before.*

The error points at the model rather than the payload. It is the validation error the API returns when you send a `system.message` event and the agent's primary model does not support mid-conversation system injection, meaning system-level context added after the session is underway. The API rejects the event in that case.

Support varies by model, so check the mid-conversation system message availability for Managed Agents and use a supported model as the agent's primary model. Subagent models play no part in this check. Managed Agents is a beta feature (`managed-agents-2026-04-01`).